Users who keep GEO and SEO data in Botify and want that data available inside Claude can turn to a plugin in the Claude marketplace on claude.com. The listing states that "Botify brings your GEO and SEO data into Claude" and sums up the aim as "AI search visibility, from insight to action". The plugin is called Botify MCP.